**Staring at a blank `SKILL.md` for a custom PDF Agent Skill. Is it OK to put real Python in there, and how do I point to a second file?**

Code blocks are fine, and an ordinary Markdown link handles the second file. Here is a body for PDF work:

````markdown
# PDF Processing

## Quick start

Use pdfplumber to extract text from PDFs:

```python
import pdfplumber

with pdfplumber.open("document.pdf") as pdf:
    text = pdf.pages[0].extract_text()
```

For advanced form filling, see [FORMS.md](FORMS.md).
````

The `## Quick start` section shows text extraction from the first page with `pdfplumber`. The closing link sends advanced form filling to `FORMS.md`, a separate file bundled in the Skill. Claude reads this body when a request triggers the Skill and opens `FORMS.md` only if the task calls for it.